Members of a car-wash chain message a Claude agent about their plans, and the developer wants it to look up an account by plate number. For now the agent shells out to a fragile script, because the command-line worker offers nowhere to register a new action.

In a self-hosted Claude Managed Agents environment, where your own worker executes tool calls, `ant beta:worker poll` has a fixed toolset: `bash`, `read`, `write`, `edit`, `glob` and `grep`. Custom tools call for the SDK worker.

The SDK's `EnvironmentWorker` runs the built-in toolset by default, so adding or replacing tools means going one level lower. In Python, create `AgentToolContext(workdir=, client=, session_id=)`, pass that context to `beta_agent_toolset(env)`, and give the resulting tools to `tool_runner()`. TypeScript names the function `betaAgentToolset(env)`. Before setting `auto` or `always_ask` on the lookup tool, upgrade the SDK that serves it.